A developer running a recipe-planning assistant on Claude Managed Agents wants to forecast the monthly bill and has been hunting for a special agent token price. No such price exists. Every token that a Claude Managed Agents session consumes is billed at the standard rate for the model in use. On Claude Opus 5.6, that means $4 per million input tokens and $20 per million output tokens. Prompt caching multipliers, which reprice tokens written to or read from the cache, apply identically inside sessions, and the cache read price differs by model.

The forecast needs a second line, because session runtime is charged in addition to tokens, at $0.08 USD per session-hour. These rates don't apply on Amazon Bedrock, where AWS bills Claude Managed Agents usage.